An end customer who continues with you needs somewhere for their Claude API requests to go before their old workspace is archived and their old user profile is deleted. Create a new workspace for the replacement profile and shift their requests to it first. Reusing the old workspace isn't possible, because Claude Platform doesn't let you swap a workspace's attached user profile. Files and other data won't carry over to the new workspace.